**Q: What order does the Zoom plugin's preflight checklist for Video SDK on Linux go in?**

The Video SDK Linux 5-Minute Preflight Runbook, part of the partner-built Zoom plugin in Anthropic's knowledge-work-plugins repository, has eight numbered steps:

1. Confirm the integration surface.
2. Confirm required credentials.
3. Confirm lifecycle order.
4. Confirm event/state handling.
5. Confirm cleanup and upgrade posture.
6. Run quick probes.
7. Use the fast decision tree, which matches symptoms to likely causes.
8. Consult the source checkpoints, which list official Zoom docs and raw docs paths in the repo.

The first five steps are confirmations about how the app is built, and the sixth tests whether it behaves as expected. The whole sequence is meant to be worked through before deep debugging begins.